# Planning brief for sales: timing a logo change around a large signup

A customer expecting to spend about $2,000 USD a month is due to link to our Linked billing app next week, and marketing wants a new logo on the same app. Linked billing is part of Claude Platform OAuth, in beta. Because Anthropic doesn't invoice our organization for its API usage, a logo change on the live app goes to review.

**If the logo goes first.** From submission until approval, **Who can link** reads **Test users only**. The earlier **Test users** list reappears, and we can add the customer's contact to it. That lets them link, under the testing cap rules: they must set a spend cap, the monthly ceiling on what we can bill them, and the field both starts and tops out at $50 USD. **Continue without a limit** isn't offered, and their Admin and Billing members can't remove the cap in the Claude Console.

**If the customer goes first.** While the app is live they can choose a high cap or none. An organization that's already linked keeps that setting through the review, even above $50 USD or uncapped. A cap edit made during the review falls under the testing rules.

**If Anthropic rejects the logo.** The new logo stays in place and the status turns to **Not approved**. New connections remain limited to test users, the testing cap rules continue, and existing links keep their caps.

**If Anthropic approves.** Any eligible customer can link again and the testing cap rules stop. A customer who linked at $50 USD can then raise or remove the cap.

**Recommendation.** Have the customer link and set their cap, then upload the logo.